**Finance wants a ceiling on how many tokens one overnight research job can burn through. The job loops over tools on the Claude Messages API for hours. Is there a sane way to stop it without killing it mid-task?**

Long tasks with many tool-use iterations can consume a lot of tokens, and threshold compaction helps you track that. This beta feature (header `compact-2026-01-12`, edit type `compact_20260112`) summarizes older context once input tokens reach a trigger you choose. Set `pause_after_compaction` to `true` so the API hands control back after each summary, and keep a compaction counter in your own code. The counter gives you an estimate of cumulative usage. Once the estimate reaches your budget, ask the model to conclude the task gracefully. The counting and the budget check both run on your side.